Section 7 of a protocol drafted with the clinical-trial-protocol skill, from Anthropic's anthropics/healthcare repository, is titled Study Intervention Discontinuation and Participant Discontinuation/Withdrawal. Claude is told to generate it in three subsections at a target of 80 lines. Subsection 7.1 covers discontinuation of the study intervention, in which the participant stops receiving the intervention but continues in study follow-up. Subsection 7.2 covers withdrawal from the study, in which the participant has no further participation.